**Taking a snapshot of a Slack channel's Claude Tag settings before you edit them**

A snapshot taken for rollback must capture what the channel itself stores. In the Claude Tag API (beta, available only to Claude Enterprise organizations), settings can live on the channel, on its workspace or in the organization's Slack defaults, and a channel inherits across those levels.

1. **Send a `GET` request and leave `include_inherited` at its default.** Every `GET` that returns channels or workspaces accepts this query parameter. The default, `false`, fills `settings` with stored values, while `true` fills it with the values that apply after inheritance. Java and PHP spell it `includeInherited`; C# and Go spell it `IncludeInherited`.
2. **Keep the nulls.** A `null` in a stored read records that the channel has no value of its own for that setting. It doesn't tell you that Claude is off or that no guest policy is in force. An inherited read loses this information for `enabled` and `guest_policy`, because neither is ever `null` there.
3. **Save the instructions from the same read.** Stored values are the way to get one level's own text. An inherited read joins the text of every level, and its instruction source list gives the contributing levels broadest first with no boundaries marked. For the workspace's text, read the workspace's stored values. The text in the Slack defaults is visible in claude.ai.
4. **Make the update without the parameter.** Sending `include_inherited` with a setup or an update returns `400`, as does a value that isn't a boolean. The update's response always holds stored values, so it compares directly with your snapshot.

If you add a second read with `include_inherited=true` for context, it can return `503` when the API can't read a level. Send that request again.